`onRawDataStatusChanged` and `onRawDataFrameReceived` are two renderer delegate callbacks in the Zoom plugin's Windows raw video capture example. The first switches on a `RawDataStatus` and handles `RawData_On` and `RawData_Off`, with a default branch for anything else. The second returns at once on a null frame and writes a log line only every 30 frames, roughly once a second at 30fps.

```cpp
switch (status) {
    case RawData_On:
        std::cout << "[VIDEO] Raw data ON" << std::endl;
        break;
    case RawData_Off:
        std::cout << "[VIDEO] Raw data OFF" << std::endl;
        break;
    default:
        std::cout << "[VIDEO] Status: " << status << std::endl;
        break;
}
```